A data engineer at a music streaming service notices that his schema lookup returns only five columns, although some questions need more before Claude writes the SQL. He wants to know what controls the count.

He uses the Python `VectorDB` class from the Claude Cookbook guide "Text to SQL with Claude" (published September 23, 2024). Its method `search(query, k=5, similarity_threshold=0.3)` compares embeddings, which are numeric vectors of text:

```python
similarities = np.dot(self.embeddings, self.query_cache[query])
top_indices = np.argsort(similarities)[::-1]
return [
    {"metadata": self.metadata[i], "similarity": similarities[i]}
    for i in top_indices
    if similarities[i] >= similarity_threshold
][:k]
```

Stored embeddings are scored against the query's embedding with `np.dot` and sorted in descending order. Those at or above the threshold are kept, and up to `k` come back as dicts with `"metadata"` and `"similarity"`. He can call `vectordb.search(query, k=10, similarity_threshold=0.3)`, as the guide does, and fewer than ten return if fewer pass the threshold.